Part 0 of the ip-legal cold-start interview, in Anthropic's claude-for-legal repository, asks who will be using the plugin day to day. It offers four options: (1) lawyer or legal professional, (2) registered patent agent, (3) non-lawyer with attorney access, and (4) non-lawyer without regular attorney access. The answer feeds the work-product header that appears on every clearance memo, cease-and-desist (C&D) draft and portfolio memo the plugin produces.